**A newcomer facing an unfamiliar bug**

Daniel is a junior developer who has just been assigned a bug in a codebase he barely knows. He wants help working out what caused it, and he also needs reference material because the error tracker is new to him.

The Sentry connector for Claude has tools for both needs. For analysis, it includes `analyze_issue_with_seer`, which analyzes an issue with Seer. The connector's Claude marketplace listing says it can trigger a Seer Issue Fix run to generate root cause analysis and can retrieve solutions.

For reference material, the Sentry connector includes two documentation tools, `search_docs` and `get_doc`.

Daniel's question about the cause therefore points to `analyze_issue_with_seer`, while his documentation questions point to `search_docs` and `get_doc`. He can get all three through the "Add to Claude" option on the Sentry listing.